**From a URL to a short summary with the Claude API**

A developer who has a URL and wants a short account of what the page says can divide the job into three parts: download the page in application code, build a prompt containing the downloaded content, and send the prompt through the Claude API to Claude Haiku, identified as `claude-haiku-5-5`. In this approach the Python program does the downloading, and the model receives the page as prompt text. The Claude Cookbook demonstrates this sequence in its recipe dated March 13, 2024, titled "Summarizing web page content with Claude Haiku."